**`organization_not_eligible`**

`organization_not_eligible` is a value of `error.details.error_code` that can come back when registering External Storage, Anthropic's record of your bucket, through the Admin API. It means that customer-owned storage, part of the Enterprise Frontier Safeguards beta, isn't available to your organization. A separate failure covers an organization that can make these requests but lacks Anthropic's approval for customer-owned storage. In that case the response tells you to contact your Anthropic account team.